Sofia, a cloud engineer at a mapping company, wants Claude to use a second Google Cloud service account alongside the first. The dialog refuses, saying an existing connection already covers one of her hosts in this bundle. She is puzzled, since the accounts differ.

Claude Tag uses the first connection in a bundle whose hosts match a request, so her new connection would never be used for the shared host. The **Connect a Google Cloud identity** dialog in **Federated agent access** therefore won't connect while another Google Cloud connection in that bundle has the host under **Allowed hosts**, whatever its provider or service account. Sofia has three fixes:

- Remove the shared host from the new connection's **Allowed Google hosts**.
- Choose another bundle.
- Give the host to the new connection by first narrowing the existing one's **Allowed hosts** in its **Edit connection** dialog.